**Q: On Pro. How do I get rid of a custom connector I added to Claude?**

Remove it from your own account on your connectors page. Go to claude.ai/customize/connectors/yours, select the connector, open its three-dot menu, select **Remove**, and confirm. These steps apply to the Free, Pro, Max, and Ultra plans, where a custom connector (a remote MCP server added by URL) is removed from the individual account. Team and Enterprise plans work differently: an Owner removes the organization's connector in **Organization settings > Connectors**. If you only want to stop using the connector for a while, you can instead turn it off from a conversation through the **+** button and its toggle.